**Long sessions fail at the gateway**

Beatriz operates her company's LLM gateway, which refuses any request over 200K tokens. Developers using Claude Code on Opus 5.6 through `ANTHROPIC_BASE_URL` report that long sessions start failing, and they work around it by restarting often.

Claude Code assumes each recognized model has its Anthropic API context window, which for Opus 5.6 is 1 million tokens. It has no way to detect a lower limit enforced by the gateway or by the server behind it.

The fix is the auto-compact window, which sets how full the context can get before Claude Code compacts the conversation. Beatriz has developers set it in the environment that starts Claude Code:

```bash
export CLAUDE_CODE_AUTO_COMPACT_WINDOW=200000
```

Sessions on every model then compact at the 200K boundary, matching what the gateway accepts.